Every time a new Claude model appears, someone at a subtitle-translation service opens a spreadsheet and types in how much text the model can take and what it supports. A script then reads the spreadsheet to decide how to split long films into requests. Twice now a typo in a cell has produced badly sized batches.

The Models API on Claude Platform removes the typing step. Code can query it to learn a Claude model's limits and capabilities, so the splitting script can ask the platform instead of trusting a hand-filled sheet. For Claude Sonnet 5.6 (`claude-sonnet-5-6`), the published limits include a 1M-token context window and 128K tokens of maximum output. How to make the query from code is described in the Models API reference at https://platform.claude.com/docs/en/api/models/list.